**Sentry issue search grammar**

The Sentry issue search grammar is the same in the API as in the UI, according to the `sentry-api` skill reference in Anthropic's claude-tag-plugins repository. The reference lists these terms, with `|` separating alternatives:

```
is:unresolved|resolved|ignored|assigned|unassigned|for_review
level:error|warning|info
assigned:me|user@x|team:slug
release:<version>|latest
environment:<env>
firstSeen:>2024-01-01
lastSeen:-24h
age:-24h
timesSeen:>100
has:<tag>
!has:<tag>
```

Beyond those, a query can use an arbitrary `tagKey:tagValue` pair, and free text searches the message.